To see how a whole Python MCP server file fits together from top to bottom, read the complete example in the mcp-builder skill's Python MCP Server Implementation Guide (`anthropics/skills`, file `skills/mcp-builder/reference/python_mcp_server.md`). Imports come first, followed by `mcp = FastMCP("example_mcp")`, which creates the server. Next are constants such as `API_BASE_URL`, then enums, then the Pydantic models that validate tool input. Shared helper functions come before the tool definitions that call them. Both the "Example" service and its URL stand in for a real API. The last two lines start the server when the file is run directly:

```python
if __name__ == "__main__":
    mcp.run()
```